A platform engineer has been asked what his company would have to change before letting several AI agents write code on the same project at once. He suspects the answer covers more than buying additional licenses.

Anthropic's 2026 Agentic Coding Trends Report lists the requirements. On the human side, it says coordinating multiple coding agents will require new skills in three areas: task decomposition (breaking work into parts), agent specialization, and coordination protocols. On the tooling side, it names two needs. Development environments will have to show the status of multiple concurrent agent sessions, so that people can see what each agent is doing. Version control workflows will have to handle simultaneous agent-generated contributions. His proposal can therefore cover training for staff alongside changes to the editor and the repository workflow.